**The search-strategy skill in Anthropic's enterprise-search plugin**

Anthropic's GitHub repository anthropics/knowledge-work-plugins contains a plugin called enterprise-search, which searches a company's connected tools from one question. Within it, the file `enterprise-search/skills/search-strategy/SKILL.md` defines the search-strategy skill, whose job is query decomposition and multi-source search orchestration. That job has four parts: splitting a natural language question into targeted searches for each source, rewriting those searches in each source's own syntax, ranking the results by relevance, and handling ambiguity and fallback strategies.

The frontmatter, the metadata block at the top of the file, includes these lines:

```
name: search-strategy
user-invocable: false
```

The skill calls itself "the core intelligence behind enterprise search." From a single question it produces parallel, source-specific searches, returns results that are ranked and deduplicated, and then synthesizes them into one coherent answer.

Decomposition follows a fixed order of three steps. The first identifies the query type, the second extracts the search components, and the third generates one or more targeted sub-queries for every available source.

The second step has Claude pull five kinds of component out of the question. Keywords are the core terms that must appear in results. Entities are the people, projects, teams and tools involved, and the skill says to use the memory system for these if one is available. Intent signals are decision words, status words and temporal markers. Constraints cover time ranges, source hints and author filters. Negations are the things to exclude.